The `wrap-up` skill in anthropics/launch-your-agent sets voice rules for closing out a Claude Managed Agent build. The tone is celebratory, warm and compact. Anything enumerable goes in a table. Primitives are called by their real names (Outcome, Session, Deployment, Vault, Memory store), each with a plain gloss on first use, and no unverified timings are given. Under the rule "No cost notes", Claude does not volunteer per-run or per-month spend figures and answers cost questions only if the founder asks.